# Questions About Which Destinations a Claude Tag Domain Entry Can Name

These answers cover domain entries, the allow and block rules in a Claude Tag Bundle. The Claude Tag API that manages them is a beta for Claude Enterprise organizations only.

**Can I paste a URL into `hosts`?**
No. A host has no scheme, port or path. The `match` object has separate lists for the other parts of a request: `ports` (1 to 65,535), `methods` and `path_patterns`. Only `hosts` is required, in allow and block entries alike, and a request has to fit at least one item in each list.

**How do I cover a domain together with its subdomains?**
List both forms:

```json
{"hosts": ["example.com", "*.example.com"]}
```

The plain name matches that single host. The wildcard reaches any depth, including `a.b.example.com`, but skips `example.com` itself.

**Can I block the whole internet with `*`?**
No. `*` matches every host, but it's permitted only in an allow entry, and it must be that entry's sole host.

**Why were `localhost` and `*.com` refused?**
The API rejects a name that contains no dot, and it rejects a wildcard placed over a top-level domain.

**If `ports` goes up to 65,535, can Claude reach HTTPS on port 8443?**
Not in an environment that Anthropic hosts. There, an allow entry can't open HTTPS on any port except 443, a non-HTTP protocol such as SSH, or a private network address.

**Do the list names change by SDK language?**
Some do. Ruby uses `http_methods`, Java and PHP use `pathPatterns`, and C# and Go use `PathPatterns`.